A logistics firm is retiring the bucket it used with a Claude-based dispatch assistant. An administrator with broad AWS rights tries to wipe every file version, yet some folders refuse the delete.

The refusal comes from the bucket policy that the Enterprise Frontier Safeguards (EFS) Terraform setup on Claude Platform attaches to a customer-held Amazon S3 bucket:

```hcl
{
  Sid       = "NobodyHardDeletesSlabVersions"
  Effect    = "Deny"
  Principal = "*"
  Action    = "s3:DeleteObjectVersion"
  Resource  = ["${local.bucket_arn}/slab/*", "${local.bucket_arn}/safeguards-data/slab/*"]
}
```

Because the principal is `*`, the denial covers everyone, the administrator included. As long as this statement stands, no request can permanently delete a version under `slab/` or `safeguards-data/slab/`. The bucket's lifecycle rules are unaffected and still remove versions on their schedule.

To empty the bucket, remove the `NobodyHardDeletesSlabVersions` statement first and then delete the versions.